**A reachable record that still fails verification**

Verification can fail even when the proof record is published at the right place and is fetched without trouble. One cause is that the login signed its timestamp with one algorithm while the record declares another. The direction makes no difference: a record declaring `k=ecdsap384` rejects an Ed25519 signature, and a record declaring `k=ed25519` rejects an `ecdsap384` one. In DNS or HTTP authentication to the MCP Registry, which is still in preview, this is an algorithm mismatch between the record's `k=` field and the `mcp-publisher` `--algorithm` flag.